Inference hooks, which connect Claude Enterprise to an organization's data security tools, come in two kinds. Prompt hooks send prompts from supported Claude products to the organization's security tool for a check. Pre-tool-call hooks check tool calls in supported Claude products before those calls run. Anthropic's announcement of November 5, 2026 listed both kinds as generally available.